**Logging raw Messages API output from `claude-fable-5-1`, I see a blank thinking block sitting directly before a `tool_use` block. Is that a bug?**

It can be normal. Claude Fable 5.1 supports progress updates, short user-facing notes on what it found and what it does next. Each one is delivered as a separate thinking block positioned immediately ahead of the tool call that it introduces, and by default the block is empty. That default is why an app that renders only text blocks appears silent between tool calls.

To see whether a blank block is an update, set `thinking.display` to `"updates"` and send the `thinking-display-updates-2026-08-18` beta with each request; the setting is in beta. Update blocks then carry text, while reasoning blocks remain empty.